**Q: How many prompt/agent hooks can run at once in Claude Code? And does a 0.5 second timeout work?**

Claude Code 2.1.312 (October 27, 2026) put a cap on both hook types. Prompt hooks and agent hooks were limited to 24 running at the same time in one session, and sub-agents count toward that per-session number, so they don't get a separate allowance. On top of those 24, at most 12 more can run if they have waited longer than the timeout of their event.

As for the half-second value: the same change made any hook `timeout` below 1 second count as 1 second. A `timeout` of half a second is therefore treated as a full second in 2.1.312.